**Porting a raw HTTP integration to the `anthropic` crate: where are the agent methods?**

*I had Managed Agents working with hand-written requests and my own header logic. Now I'm switching to the Rust SDK and can't spot the agent or environment calls on the client. Should I keep my header code too?*

Look one level down. In the Rust SDK, the Managed Agents methods sit under `client.beta()`, so agents are reached through `client.beta().agents()` and environments through `client.beta().environments()`. Sessions and vaults follow the same pattern. You can delete the beta header code, because these methods add their beta header themselves.

```rust
let agent_id = client.beta().agents().create(params).await?.id;
```

Here `client` is your SDK client and `params` is an `AgentCreateParams` value.